**Finding which organization setting changed**

To learn which organization setting was altered and what it held before and after, read three fields on the entry describing the change: `type` identifies the setting, `previous_value` holds the old value and `current_value` the new one. Code that parses these entries should tolerate a missing or null value, since both value fields are optional and nullable. Claude Science, Artifact and skill sharing changes all follow this pattern. The entries sit in the `updates` array of a `ClaudeOrganizationSettingsUpdated` activity, which the Compliance API activity feed returns from `GET /v1/compliance/activities`.